**Oversharing and agent sprawl surfaced within 24 hours**

Within 24 hours is the time frame in which one Claude Compliance API integration surfaces agent sprawl, data oversharing, and risky user behavior in Claude Enterprise. To help teams remediate the root cause, it links identity, data, and model in a context graph. The vendor is Opsin, which focuses on AI risk and agent governance. Before connecting, the organization's Primary Owner has to enable the Compliance API.